**Q: We have dozens of customers linked through Claude Platform OAuth. To simplify our token cache, could we keep one customer's access token warm and route every customer's billed request through it?**

That design won't work. In Claude Platform OAuth (currently a beta), an access token is returned for a specific connection, the record of a link to your app, and the kind of connection sets whom the token can bill. A token from a customer's connection can bill only that customer, so Acme's token can't put usage on Globex's account. A token from a sign-in connection, which ties a person's Claude account to your app, can't bill anyone. Key your cache by connection ID (the value starting with `ocon_`) so each billed request uses the token belonging to the customer it should bill.